Claude Code had become part of the engineering workflow in JPMorganChase's Asset & Wealth Management business, according to an Anthropic article dated November 9, 2026. Anthropic said that teams in that business were moving faster. At the same time, they were putting every change through more rigorous testing before it reached clients.